**Q: I rewrote the analyst's system prompt in the Chat SDK × Claude Managed Agents quickstart. I just run `npm run setup` again to apply it, right?**

No, re-running `npm run setup` would create a duplicate agent, since that command is one-time provisioning. Use the update command:

```bash
npm run update-agent
```

In `managed-agents/chat-sdk` (anthropics/claude-quickstarts), the agent's entire identity lives in `setup/agent-config.ts`, meaning its name, model and system prompt. After you edit that file, `npm run update-agent` pushes the edited config onto the existing Claude Managed Agents agent as a new version.